**What do I actually walk away with from Anthropic's day-one Claude webinar for nonprofit staff?**

Anthropic names four takeaways for "Claude for Nonprofits: A Staff Guide to Making Claude Useful on Day One." The first is one piece to send this week. The second is one thing to do again next week "so it sticks." Attendees also come away knowing what their organization's AI use policy lets them put into Claude. Finally, they get a short note for whoever manages their account, and the session covers the one thing to ask an admin for.